The Qodo Skills plugin connects Claude Code to the Qodo platform. Its claude.com marketplace listing says that it brings shift-left code review, meaning review moved earlier in the process, into the development workflow. The connection gives developers two abilities: they can fetch and enforce repository-specific coding rules before they commit, and they can resolve Qodo pull request (PR) review issues directly from the terminal.